**We've got a long history of incidents and rolled-back merges. Does the Claude Code team's review webinar suggest any use for that?**

It does. One announced topic of Anthropic's webinar "How the Claude Code team does code review," scheduled for November 18, 2026, is how to turn past incidents and reverts into an eval. An eval is an evaluation, a set of test cases for measuring how well a system performs, and reverts are merged changes that were later undone. Here the system in question is the reviewer. Anthropic describes the purpose as an eval "that improves your reviewer over time," with a team's earlier failures as the raw material.